An eval runner, the script that runs a Claude-powered application against each test input, should go through the application's own code. In the claude-api skill's build-eval workflow, it must not rebuild the Claude API call from the system prompt and model string found in the codebase. The eval needs to exercise the app's retry logic, tool wiring, context assembly, and whatever else sits between an input arriving and Claude being called.